**One kind of session ignores the display preference**

Dmitri prefers the traditional terminal look while he works on his research code, so he ran `/tui default` in Claude Code. His ordinary sessions follow that choice. Whenever he opens a background session from agent view, though, it appears in the other display style, and he suspects that his settings file is broken.

Nothing is wrong with the file. The `/tui default` command wrote the `tui` key, which selects the classic main-screen renderer:

```json
{
  "tui": "default"
}
```

Background sessions opened from Claude Code's agent view are an exception to that key. They always use the fullscreen renderer, the flicker-free alt-screen renderer with virtualized scrollback, whatever value `tui` holds. Dmitri can stop editing the setting, since neither `"default"` nor any other `tui` value changes how those background sessions are drawn.